The `sub` of the user is what you store a refresh token with in Sign in with Claude (beta). When the authorization included the `offline_access` scope, the response in Step 3, where the back end exchanges the code, gains a `refresh_token`. Hold on to that value until Step 5, the step that creates or links the account, and save it there alongside the `sub`. If a refresh token is already saved for that user, the new one takes its place.